The Visual Hierarchy check is the third dimension in the critique framework of the design-critique skill, found in the Design plugin of Anthropic's GitHub repository anthropics/knowledge-work-plugins. It asks four things about a design: whether there is a clear reading order, whether the right elements are emphasized, whether whitespace is used effectively, and whether typography is creating the right hierarchy.